Halfway through a refactor of a billing module, Tomás sees this line once in Claude Code and wonders whether he should cancel the run and reinstall something:

```text
Error: No such tool available: <tool name>
```

He can let the work continue. Each Claude Code session has a tool list, the set of tools that Claude can call in that session, and this error means Claude used a name that isn't on it. A call whose tool name Claude Code cut to 200 characters fails with the same error.

Claude Code hands the error back to Claude as the result of the tool call, Claude reads it, and the turn goes on. A single occurrence therefore needs no action from Tomás. Repeated failures on an MCP server's tools are different and call for checking that server's status with `/mcp`.